**Q: My document is Markdown. How does the document-critique template turn it into something readable in the HTML page?**

The playground plugin's document-critique template, from Anthropic's claude-plugins-official repository, handles markdown-style formatting line by line:

````javascript
// Skip ``` lines, wrap content in code-block-wrapper
if (line.startsWith('```')) {
  inCodeBlock = !inCodeBlock;
  // Open or close wrapper div
}

// Headers
if (line.startsWith('# ')) renderedLine = `<h1>...</h1>`;
if (line.startsWith('## ')) renderedLine = `<h2>...</h2>`;

// Inline formatting (outside code blocks)
renderedLine = renderedLine.replace(/`([^`]+)`/g, '<code>$1</code>');
renderedLine = renderedLine.replace(/\*\*([^*]+)\*\*/g, '<strong>$1</strong>');
````

A line starting with three backticks is skipped and toggles the `inCodeBlock` flag, which opens or closes a code-block-wrapper div. Lines starting with "# " become h1 elements, and lines starting with "## " become h2 elements. Outside code blocks, two regex replacements turn backtick spans into code elements and double-asterisk text into strong elements.